# Reference Card: Attached Skills in the TypeScript SDK

**Product:** Claude Managed Agents (beta `managed-agents-2026-04-01`)

**Where they go.** A skill packages workflows, context and best practices that an agent loads on demand. An attached skill belongs to the agent definition, next to `name`, `model` and `system`, and is set when you call `agents.create()`.

```ts
const agent = await client.beta.agents.create(
  {
    name: "Financial Agent",
    model: "claude-opus-5-6",
    system: "You are a financial analysis agent.",
    skills: [
      { type: "anthropic", skill_id: "xlsx" },
      { type: "custom", skill_id: "skill_abc123", version: "latest" },
    ],
  }
);
```

**Fields of a skill reference**

| Field | Pre-built by Anthropic | Created by your organization |
|---|---|---|
| `type` | `"anthropic"` | `"custom"` |
| `skill_id` | The skill's name | The ID from the Skills API |
| `version` | Optional | Optional |

**Custom entries.** The second entry in the listing points to a skill that the organization created through the Skills API. The value `"skill_abc123"` is an ID. Only Anthropic's skills are referenced by name.

**Versions.** On either kind of entry, `version` holds `"latest"` or a specific version number. Deleting `version: "latest"` from the custom entry would change nothing, since an absent `version` means `"latest"`.

**Alongside repository skills.** A cloud-sandbox session that mounts a GitHub repository also loads skills from that repository's root `.claude/skills` directory, and these coexist with the attached ones. Should the repository contain its own `xlsx` skill, the agent has both it and the attached `xlsx`, each announced with its own path. The same holds when two mounted repositories each provide a skill of the same name.

**Limit.** A session holds at most 500 skills, counted once across all its agents.